After a move to a new AWS account, a bike-share company's maintenance-ticket sorter stopped signing in to the Claude API. AWS STS still issues identity tokens, yet each exchange is refused.

The sorter uses the STS path of Workload Identity Federation. There, the most common AWS-side cause of a failed exchange is an `iss` mismatch. The `iss` claim names the token's issuer, and the account's STS issuer URL must match the `issuer_url` of the registered federation issuer exactly. That URL is unique to each AWS account, so the one registered for the old account does not match.

The current value appears in the **Get Token Issuer URL** field under **IAM > Account settings**, in the form `https://<uuid>.tokens.sts.global.api.aws`. It can also be printed:

```bash
python3 -c "import boto3; print(boto3.client('iam').get_outbound_web_identity_federation_info())"
```

Compare it character by character with the registered `issuer_url`.